# Humans, scripts and agents in the Claude Code Migration Kit: a comparison

The Claude Code Migration Kit, a starter kit for language migrations with Claude Code, divides work among three parties.

| Party | Examples of its work |
|---|---|
| Human | Clones the kit, loads `CLAUDE.md`, drafts the rulebook with Claude, signs off at gates |
| Scripts | Build the dependency map, run the survey build |
| Agents | Survey the codebase, audit the rulebook, fix compile errors |

**The human** clones the kit inside or next to the target repo with `git clone <kit> ./migration-kit` and copies or `@`-imports its `CLAUDE.md`, the manual every session reads, before the six steps start. Installing the skill to `~/.claude/skills/code-migration` is optional and requires replacing `[kit path]` in SKILL.md. Sign-off consists of launching the next phase once a workflow has returned its evidence and exited.

**Scripts** produce the dependency map, which the kit makes deterministic rather than leaving to agent judgment. `scripts/depmap_*.py|.mjs`, used with `prompts/01`, orders the work and detects cycles among files and among the target's packages. Unchecked package-level cycles cost Bun's port ~16K compile errors despite a clean file graph. In Step 4 (`prompts/05-survey-build.md`), a single survey build grades everything and its errors form a machine queue sliced by module.

**Agents** gather codebase facts for the Step 1 rulebook, `migration/RULEBOOK.md`, which records anything two agents could answer differently, and adversarial reviewers audit it with one mistake class apiece. Step 4's fixers have no compiler access, with the bans kept in `templates/settings.json`. When a prompt says "use a workflow," it means parallel subagents that complete the phase and stop at the gate, a Task/Agent fan-out in stock Claude Code. Queues are defined by what is on disk, so resuming after a stop is a re-invocation.